Revocation power follows possession: the party holding a key is able to revoke it for whatever traffic uses that key. So when a business that serves customers with Claude has a customer who requires that ability, it has grounds to use the customer's own bucket and key in Enterprise Frontier Safeguards (EFS). A customer without that requirement may hold just the bucket, because EFS doesn't demand a customer-supplied key.